Idle sandboxes need time to save their memory store files before you stop them for an upgrade of self-hosted Claude Managed Agents on Docker Compose. With default settings, 2 minutes covers it. A stack with a changed idle setting needs its own figure, which is 1 minute longer than the value that the old `.env` gives for `CMA_SANDBOX_MAX_IDLE`.